**Supplying config and secrets to Claude apps gateway on EKS**

Three options exist for populating the Kubernetes Secrets that Claude apps gateway needs on Amazon EKS: create them with `kubectl`, or source them from AWS Secrets Manager using either External Secrets Operator or the AWS provider of the Secrets Store CSI driver. In the example AWS deployment (a sample, not a supported production setup), they appear in the container as files under `/secrets`, while a ConfigMap provides `gateway.yaml`. The config points at each file with the `${file:/secrets/...}` form.

```yaml
session:
  jwt_secret: ${file:/secrets/jwt-secret}
```